An engineering manager preparing a talk wants to explain when programmers stopped merely asking a chat window questions and began handing whole jobs to an AI. Anthropic's April 2026 article on deploying Claude Cowork dates that shift to 2025, when Claude Code put an agent in the command line. By Anthropic's account, using AI at work a few years earlier meant asking a question and getting an answer. With Claude Code, developers started delegating some of their most tedious and time-intensive workflows. The article's examples are parsing through data, modernizing legacy systems, and shipping features across multi-service codebases. It adds that developers did this while connected to their most critical business systems. For her slides, the manager can cite 2025, the command line and those three kinds of work as Anthropic's description of the change.